The **Enterprise Frontier Safeguards** card shows two storage settings for a workspace: **Sealed Safety Data storage** and **Safety Case and Transcript storage**. The first sets where Anthropic sends Sealed Safety Data, the prompts, responses, and model reasoning encrypted in Anthropic's format. **Sealed Safety Data storage** is required, and it offers only your own storage. Enterprise Frontier Safeguards is in beta.